A grant writer's research assistant, built on the Claude Messages API, fetches funders' web pages. Some pages are very long, and the freelancer who maintains the assistant wants to limit how much of the context their text takes up.

`WebFetchTool20250910` has an optional `max_content_tokens` number for this. It is the maximum number of tokens used by including web page text content in the context, and its minimum value is 1.

```json
{
  "type": "web_fetch_20250910",
  "name": "web_fetch",
  "max_content_tokens": 5000
}
```

Two cautions apply. The limit is approximate, so 5000 is not an exact cutoff. It also does not apply to binary content such as PDFs. When a funder publishes its guidelines as a PDF, this setting does not cap that content, and the freelancer should plan for those fetches with that in mind.